At an architecture firm, staff keep getting a live design canvas in their Claude chats whenever they mention a project board. The IT manager, an owner on the firm's Enterprise plan, finds it distracting and is about to remove the whole integration, even though people rely on its other tools.

A narrower control exists. The canvas comes from an interactive connector, a connector that displays a live app such as a dashboard, task board or design tool inside a Claude conversation. Owners on Team and Enterprise plans can disable the specific tool calls that render interactive connectors. The manager goes to Organization settings > Connectors and disables the tool call that renders the canvas. Because the control applies to specific tool calls, there is no need to remove the connector from the organization.